**The 200-line guideline in Claude Code**

Under 200 lines is the size that the Claude Code memory guide recommends for a project's always-loaded instruction file. The reason is attention: whatever the file contains is present in every session, so an instruction about deploys also draws on Claude's focus during an unrelated bug fix. Irrelevant lines carry the same cost as relevant ones, which argues for trimming anything Claude can learn from the code itself. The file this guideline applies to is `CLAUDE.md`.